**Do I need a full desktop just to fill in web forms?**

*I was about to spin up a virtual desktop so Claude could work through a few websites. It feels like overkill.*

For work that never leaves the browser, choose Claude's browser use tool. It lets Claude navigate, read, and interact with webpages in a browser environment that you provide, and it fits such tasks more closely than the computer use tool does.

The computer use tool is built for desktop interaction: it gives Claude screenshots plus mouse and keyboard control of a computer environment. So the deciding question is whether the task stays inside webpages. Filling in forms across several sites does, which points to browser use.